# Review checklist for an html-plan page

This checklist covers three blocks of html-plan, a plugin in Anthropic's claude-plugins-community repository that renders a plan as one HTML page: `doc-schema` for data shapes, `doc-code` for code slices and `doc-ask` for decisions.

- **Every schema has `lang`.** The attribute is mandatory: `ts`, `sql`, `proto`, `json`, `py`, `graphql`, or the language the project uses. Untyped code gets `lang="js"` with a JSDoc typedef or an object literal commented key by key. Check for a `title` that names it and an `id`, which keeps edits through a reload.

- **Real code is cited.** Existing code uses `src` with `lines="a-b"`, or `lines="40"` for one line. Pack, the bundling script, reads it under `--root` and stamps the commit if that is a git checkout. `ref="<sha|branch>"` pulls it from git.

- **Unwritten code is labelled.** It is pasted with "sketch" in the `title`; `lang` picks the highlighting and `start="38"` would set the opening line number.

```html
<doc-code title="limits.ts · sketch" lang="ts">
<script type="text/plain">
export async function assertUnderLimit(userId: string) {
  if (await store.countScheduled(userId) >= 50) throw new LimitError(50)
}
</script>
</doc-code>
```

- **Each decision uses the fitting control.** One choice means radios; several means checkboxes with a single `name`; free text means `<textarea name>` or `<input type=text name>`; a scale means `<input type=range name min max value>`; ordering means `<ol class="rank" data-name="x"><li data-value="a">`, dragged to rank. `<div class="opts-row">` arranges short options in a row.

- **No radio group lacks `checked`.** That option is the author's recommendation and shows a "suggested" tag, which makes "I changed nothing" a complete reply.

- **Consequences are conditional.** An element with `data-if="name=value"`, such as `data-if="retry=no"`, appears only under that answer. The operators `!=`, `~` (contains) and `&&` work too.